The file at `/tmp/gha-jwt` was never created, and a greenhouse-sensor dashboard's GitHub Actions job cannot reach the Claude API. Its developer set the federation environment variables but assumed GitHub would supply the proof of identity unprompted.

With Workload Identity Federation (WIF), a workflow exchanges GitHub's OIDC token, a signed JSON Web Token describing the run, for a short-lived Anthropic access token. GitHub issues that token only to jobs that explicitly request it. The workflow first grants the permission:

```yaml
permissions:
  id-token: write
  contents: read
```

A step placed before the script then fetches the token, with `https://api.anthropic.com` as the audience, and saves it to the path held in `ANTHROPIC_IDENTITY_TOKEN_FILE`:

```yaml
- name: Fetch GitHub OIDC token
  run: |
    curl -sS -H "Authorization: Bearer $ACTIONS_ID_TOKEN_REQUEST_TOKEN" \
      "$ACTIONS_ID_TOKEN_REQUEST_URL&audience=https://api.anthropic.com" \
      | jq -r .value > "$ANTHROPIC_IDENTITY_TOKEN_FILE"
```

The runner itself exposes both `ACTIONS_ID_TOKEN_REQUEST_` variables inside the job.